**I installed Claude Code with Homebrew a while back and assumed it keeps itself current. A coworker says mine is probably stale. Who's right?**

Your coworker is. Only native installs of Claude Code auto-update in the background. Homebrew and WinGet installs do not, so you have to upgrade them yourself from time to time.

For your Homebrew install:

```
brew upgrade claude-code
```

For a WinGet install:

```
winget upgrade Anthropic.ClaudeCode
```

Someone on a native install normally has nothing to do, but can force an update right away instead of waiting for the background one:

```
claude update
```

So the habit you need depends on how Claude Code was installed: none for the native installer, and a periodic upgrade command for Homebrew or WinGet.